**HTTP verification with a key held in Azure Key Vault**

To fill the verification file for the official MCP Registry when your ECDSA P-384 key sits in Azure Key Vault, try logging in once before the file exists. The attempt reveals the public key in an "Expected proof record" of the form `v=MCPv1; k=ecdsap384; p=${PUBLIC_KEY}`. Paste it into `./mcp-registry-auth`, publish it at `/.well-known/mcp-registry-auth` on the domain, and try again to sign in to the Registry, which is still in preview. Each attempt is the same `mcp-publisher login http azure-key-vault` call.

```bash
MY_DOMAIN="example.com"
MY_KEY_VAULT="MyKeyVault"
MY_KEY_NAME="MyKey"

mcp-publisher login http azure-key-vault --domain="${MY_DOMAIN}" --vault "${MY_KEY_VAULT}" --key "${MY_KEY_NAME}"
```